**Recent usage filter and query frequency ranking**

A recent usage filter and query frequency ranking are two refinements that the Claude Cookbook guide "Text to SQL with Claude" (September 23, 2024) suggests for RAG (Retrieval Augmented Generation), the step that finds relevant schema to include in Claude's prompt. The recent usage filter limits the lookup to tables queried a certain number of times in a set timeframe, which focuses on fresh, actively maintained data. Query frequency ranking orders the RAG results by how often each table is queried in production. Both help retrieval stay relevant as a database grows.